**`CLAUDE_CODE_SIMPLE_SYSTEM_PROMPT=0`**

`CLAUDE_CODE_SIMPLE_SYSTEM_PROMPT`, when set to `0`, keeps Claude Code's full system prompt:

```
CLAUDE_CODE_SIMPLE_SYSTEM_PROMPT=0
```

The setting matters because of a change in Claude Code 2.1.312 (October 27, 2026). That release moved Bedrock, Vertex, Foundry and Mantle to the shorter system prompt for model names that Claude Code doesn't recognize, such as custom deployment names and inference profile ARNs. The shorter prompt applied even when such a name fronted a Sonnet or Haiku model.